**The setup token in a Claude Enterprise MCP tunnel**

A setup token is an Owner-created credential that lets the tunnel stack's setup component add its certificate authority (CA) to an MCP tunnel through the tunnel certificate API, which is in beta. With the **Setup token** certificate option, its job ends once setup passes, so revoke it at that point. Neither a running install nor its certificate renewals use it. Until it is revoked or expires, whoever holds the token can add or revoke a CA on the tunnel.